The legal director of a brewery is reviewing a dispute over malt that was to arrive in monthly truckloads. She needs to know how her proof chart should characterize the agreement before she signs anything built on it.

In civil mode, the claim-chart skill from the litigation-legal plugin in Anthropic's claude-for-legal GitHub repository has a default for this case. If a contract calls for goods to be delivered in separate lots, meaning multiple shipments or deliveries, it tells Claude to use U.C.C. § 2-612 installment-contract framing. The skill's reason is that § 2-612 is the governing regime and the analysis is materially different from single-delivery breach. Claude is also told to flag the choice for the signer in these words: "This is drafted as an installment contract under § 2-612 — confirm that characterization matches the contract's delivery structure." The director checks the delivery clause and confirms or corrects it.